A turn in a local session transcript sometimes comes back from Anthropic's Compliance API with no content at all. To find out why, read the message's `provenance` object: its `type` will be `content_unavailable`, and a string beside it gives the cause. That string is `reason`. Six values are documented for GET `/v1/compliance/apps/sessions/local/{local_session_id}/messages`: `oversize`, `retention_elapsed`, `not_yet_available`, `cmek_key_revoked`, `client_aborted` and `not_captured`. Client code should also accept a value outside those six without failing.